Some members of an organization may belong to none of the RBAC Groups listed in `rbac_group_order`, which is the RBAC Group order for Claude Code managed settings. While the organization is in `rbac_groups` mode, those members get the default Claude Code managed settings. The test is membership in a group that appears in the order, and the beta Claude Code Managed Settings API names the resource `rbac_group_default`.